Extended thinking, the deprecated Claude API mode that sets a fixed budget through `budget_tokens`, fits two situations. The first is needing thinking from a model that rejects adaptive thinking. The second is maintaining existing code that sets a thinking budget, until that code can be migrated. All other work belongs on adaptive thinking, even when the model accepts both modes. On those models, the effort setting provides control over depth and cost.